**Editor's corrections to a draft wiki entry on message threads**

The draft described message threads, which let a Claude Messages API client send only new messages while the server briefly keeps the conversation. Four sentences needed fixing.

> "Threads are generally available on the Claude API and in beta elsewhere."

They are in beta everywhere they are offered: the Claude API, Microsoft Foundry, Claude Platform on AWS and Claude Models on Google Cloud (Anthropic managed). The beta header is `message-threads-2026-08-12`.

> "Only Claude 5 models can use them."

Six 4-series models are supported too. They are claude-haiku-4-5-20251001, claude-sonnet-4-6, claude-opus-4-5-20251101, claude-opus-4-6, claude-opus-4-7 and claude-opus-4-8.

> "Nothing is written to disk, so threads count as zero data retention."

The premise is close, and the conclusion is wrong. A thread's contents, meaning the conversation, the system prompt and the tools, stay in memory, are encrypted under a key that the server manages, and are never written to durable storage. The API deletes them no later than 1 hour after the thread was last used, whatever expiry it had set. Even so, message threads are not eligible for zero data retention (ZDR).

> "Once an application uses threads, its other features lose ZDR."

They don't. Using message threads does not affect your use of other ZDR-eligible features.

The corrected summary line reads: "Message threads are a beta feature on four platforms, cover both 4-series and 5-series Claude models, delete their in-memory contents within 1 hour of last use, and are not ZDR eligible."